**Q: I like having several agents going at once in Claude Code for VS Code, but I keep losing track of who is doing what. Is there a decent view for that, and where do I see what an agent came back with?**

Claude Code 2.1.334 (December 1, 2026) improved this in the new look of Claude Code in VS Code. Agent rows began naming both the agent and its task. The agent map, opened with `/tasks`, showed each working agent's latest step and folded the earlier steps, so the current activity is what you see first. For results, look at the card of an agent that is done: from that release, a finished agent's card showed its report. All three changes were made for the new look.